A cook-along app talks users through an all-day holiday menu on Claude Opus 4.8. When someone flips the units switch to metric at hour three, the app rewrites the instructions at the top of the prompt, and the cached conversation stops being reused.

Mid-conversation system messages, launched on May 28, 2026, solved this. On Claude Opus 4.8, a developer could put a message with `role: "system"` inside the `messages` array, after a user turn. The new instruction arrived where it became relevant, which preserved prompt cache hits when instructions changed during a long-running session.

For the cooking app, the metric instruction goes in as a system message after the user's latest turn, and the opening prompt stays untouched. No beta header was required, but these messages were subject to placement rules.